**A conversation while setting up a first connector sign-up test**

*A new engineer and a teammate are working on sign-up from their connector, which uses signing in with Claude, a beta service.*

**New engineer:** I signed in to our app with Claude, but our connector isn't in my Claude account. Is that a bug?

**Teammate:** No. Signing in to the product doesn't add the connector. For people who start with us, we put a **Connect to Claude** button on the page after sign-in. It links to `https://claude.ai/directory/connectors/SLUG`, with our listing's slug replacing `SLUG`.

**New engineer:** Then how do I test the other direction, where someone signs up while adding the connector?

**Teammate:** Use the test server, and switch to a browser that isn't logged in to our product. You also need a Claude account whose email address has no account on the test server and appears on the test app's **Test users** list.

**New engineer:** Our listing points at production, though.

**Teammate:** For this check, you add the test server to Claude as a custom connector, using that Claude account, and connect it. When the browser reaches our authorization endpoint, add `&idp_hint=claude` to the URL and load it again. That parameter is what Claude sends after someone clicks **Continue with Claude**.

**New engineer:** The endpoint redirects before I can edit anything.

**Teammate:** Open the browser's network panel and copy the endpoint's URL from there. After you load it with the parameter, our optional **Continue with Claude** page shows, so click its button. Products without that page skip the click.